The Zoom Calendar settings endpoints act on the calendar settings of the authenticated user. In `granular-scopes.md`, the Zoom plugin's granular OAuth scopes reference in Anthropic's knowledge-work-plugins repository, `calendar:read:setting` gets a specified setting and `calendar:read:list_settings` lists all of them. Neither read scope is shown with an `:admin` variant. The endpoint that patches settings is the exception among the three: it is listed with both `calendar:update:setting` and `calendar:update:setting:admin`.